**Bug ticket: the wait-time panel breaks when the queue is empty**

*Component:* shared dashboard for self-hosted Claude Managed Agents environments (beta, header `managed-agents-2026-04-01`), fed by one Go collector and one Java collector. This ticket is an illustrative example.

*Symptom:* whenever the queue drains, the "oldest wait" panel errors out.

*Cause:* both collectors assume that the queue statistics always contain a timestamp in `oldest_queued_at`. That field marks the oldest item still in the queue, counting items that await a claim as well as items claimed but not yet acknowledged. If neither kind exists, the JSON value is `null`. The Go SDK surfaces that as the empty string `""`, and the Java SDK as `Optional.empty()`.

*Fix:* treat the empty case as "nothing is waiting" and skip the age calculation. For future collectors, Python and Rust report `None` and Ruby reports `nil`.

*Related cleanup:* the panel definitions mix up field spellings, which differ by SDK.

| JSON field | Go and C# | Java and PHP |
| --- | --- | --- |
| `depth` | `Depth` | `depth` |
| `pending` | `Pending` | `pending` |
| `oldest_queued_at` | `OldestQueuedAt` | `oldestQueuedAt` |
| `workers_polling` | `WorkersPolling` | `workersPolling` |

*Reviewer's note:* someone suggested treating the missing timestamp as a sign that workers are down. It says nothing about workers, only that no item is waiting. Liveness has its own field, `workers_polling`, which counts workers that have polled in the last 30 seconds. The liveness alert should read `WorkersPolling` in the Go collector and `workersPolling` in the Java collector.